Bash tool calls are the channel through which Agent Skill files enter Claude's context. On a Skills-supported model such as `claude-haiku-5-5`, Claude issues a command and the file's text returns in the tool result's `stdout`:

```text
Tool use: Bash ("cat /mnt/skills/pdf/SKILL.md")
Tool result: {stdout: "...contents of the SKILL.md file..."}
```

A file that `SKILL.md` references, such as `forms.md`, needs its own Bash call and comes back in its own result.